While reconciling Claude spending, a finance analyst named Priyanka built her category list from one type definition and is unsure why a second, similarly named type has an extra entry. She is working with the Claude platform's beta organization Analytics API.

There are two cost type definitions, and they differ by one value:

```
BetaAnalyticsCostType = "code_execution" or "tokens" or "web_search"

BetaAnalyticsGroupedCostType = "code_execution" or "session_usage" or "tokens" or "web_search"
```

`BetaAnalyticsCostType` has three values: `"code_execution"`, `"tokens"` and `"web_search"`. `BetaAnalyticsGroupedCostType` has those same three plus `"session_usage"`. If Priyanka's spreadsheet handles data typed as `BetaAnalyticsGroupedCostType`, it needs a fourth column for `"session_usage"`. A list copied from `BetaAnalyticsCostType` alone would leave that category out.